`slack_search_channels` is the first tool that the `summarize-channel` command tells Claude to use. That command belongs to the partner-built Slack plugin in anthropics/knowledge-work-plugins, and it summarizes recent activity in a channel. In step 1, Claude calls `slack_search_channels` to find the channel ID that matches the channel name the user provided. The step also says to strip any leading `#` from the argument before searching.